An organization admin has the option, in the Claude Console, to stop PDFs from being passed by URL. Developers in that organization can still send PDFs in two ways: base64-encoded data, or a `file_id` from the Files API. Once the option is in effect, any request that points Claude to a PDF by URL fails, and the error code is `organization_media_urls_disabled`.